At a language school, an engineer runs a service that listens to online Zoom classes. It drops out at moments that seem random, and the logs show a second connection to the same class appearing just before each drop.

The Zoom RTMS troubleshooting guide in the partner-built Zoom Plugin for Claude (anthropics/knowledge-work-plugins on GitHub) explains this pattern. Zoom RTMS allows only 1 connection per stream. A webhook is the HTTP call that Zoom makes to the app, and if the app's handler takes too long to respond, Zoom retries it. The retry creates a second connection, and that second connection kicks out the first. The visible results are random disconnections and duplicate connections.

The engineer's fix, according to the guide, is to respond 200 to the webhook immediately, before any processing.